**Which `$TMPDIR` a Bash command sees in Claude Code**

The `$TMPDIR` value inside a Bash command run by Claude Code depends on platform and sandboxing. An unsandboxed command takes the value from your shell whenever the shell sets one. On native Windows with no shell value, a command referencing `$TMPDIR` gets your temp directory override, falling back to `%TEMP%` if you set none. A sandboxed Bash subprocess on macOS or Linux is handed a short path under the system default when the override is long, which protects tools that fail on overlong temp paths. The override in question is `CLAUDE_CODE_TMPDIR`, and Claude Code's own temp files use it in every case.